To be safe, the maintainer of a broken-link checker wrote a pattern that strips "so far" from interim findings before joining them to the finished report. The worry was that Claude would think the crawl was unfinished.

With async tools on the Claude Messages API, that cleanup isn't needed here. The case arises when a response is left out of `messages` and the last `user` message holds a progress update, a later `status: "running"` result with output. The update and the newer result become one block with the newer `status`. Words such as "so far" can stay, because the API tells Claude a late result's `status`.

```json
{ "type": "tool_result", "tool_use_id": "toolu_08", "content": "So far: 4 dead links\nCrawl complete: 9 dead links in total" }
```

A call's first running result is treated differently. It's replaced by the final result alone, since still-running wording there can lead Claude to call `wait` and not report.